# Runbook: using Claude Code to upgrade the model in a Java Bedrock project

This runbook applies to a Java project that calls Claude in Amazon Bedrock through `bedrock-mantle`, the endpoint that serves the Messages API, and currently uses an older Claude Opus model.

**Step 1: bring the tool up to date.** Run `claude update`. Claude Code is meant to be on its latest version when it works with Claude in Amazon Bedrock.

**Step 2: request the migration.** Claude Code can move project code to a newer model through its `/claude-api` command. Enter:

```text
/claude-api migrate this project to the latest Claude Opus model
```

**Step 3: compare the result with a known-good call.** For Claude Opus 5.5, a Java request imports `com.anthropic.bedrock.backends.BedrockMantleBackend`, hands that backend to the client builder, and sends the prefixed model ID:

```java
AnthropicClient client = AnthropicOkHttpClient.builder()
    .backend(BedrockMantleBackend.fromEnv())
    .build();

Message message = client.messages().create(
    MessageCreateParams.builder()
        .model("anthropic.claude-opus-5-5")
        .maxTokens(1024)
        .addUserMessage("Hello, Claude")
        .build()
);

message.content().stream()
    .filter(ContentBlock::isText)
    .findFirst()
    .ifPresent(block -> IO.println(block.asText().text()));
```

Claude Opus 5.5 is not an open-access model, so review its criteria under Amazon Bedrock model access in the AWS console before deploying.

**Step 4: confirm the endpoint for any other target.** A newer model is not always on `bedrock-mantle`. Claude Fable 5.2 and Claude Mythos 5.2 are examples: Amazon Bedrock provides both exclusively through `bedrock-runtime`, the endpoint for `InvokeModel` and `Converse`. Editing the model string in the code above will not reach them. When a target model is absent from the `bedrock-mantle` lineup, look for it among the `bedrock-runtime` models.